A sponsor's medical writer is moving from a chemotherapy protocol to an immunotherapy one and wonders which side effects deserve their own dosing rules now. The clinical-trial-protocol skill in Anthropic's anthropics/healthcare repository includes an intervention-specific toxicity table in protocol Section 6.2 whose contents depend on the type of therapy. For immunotherapy it lists immune-related pneumonitis, colitis/diarrhea, hepatitis, endocrinopathies (thyroid, pituitary, adrenal) and dermatitis, with management algorithms covering corticosteroid dosing (prednisone 1-2 mg/kg/day), taper schedule and resumption criteria. For chemotherapy it lists peripheral neuropathy with functional impact grading, ototoxicity, cardiotoxicity with LVEF (left ventricular ejection fraction) thresholds, and mucositis/stomatitis. For targeted therapy it lists rash or dermatologic toxicity, diarrhea, hypertension, hand-foot syndrome and target-specific toxicities. The generated protocol is preliminary and requires professional consultation.